**Our proxy allowlists Claude API traffic by URL and header. If we start streaming replies, do we need new rules?**

The existing rules cover it, because streaming on the Claude Messages API is switched on in the JSON body. Add `"stream": true`, and the reply comes back as Server-Sent Events (SSE), a sequence of named events, instead of one JSON document. The URL stays `https://api.anthropic.com/v1/messages`, and the `Content-Type`, `x-api-key` and `anthropic-version` headers match a non-streaming call exactly. The code that reads the response is what has to change.

```bash
curl https://api.anthropic.com/v1/messages \
  -H "Content-Type: application/json" \
  -H "x-api-key: $ANTHROPIC_API_KEY" \
  -H "anthropic-version: 2026-10-21" \
  -d '{"model":"claude-opus-5-6","max_tokens":64000,"stream":true,"messages":[{"role":"user","content":"Describe a lighthouse at dawn"}]}'
```